Async tools work with four Opus models, three each from Fable, Mythos and Sonnet, and one Haiku model. The stable Claude Messages API feature, which lets a slow tool's result follow later, supports:

- Opus: `claude-opus-5-6`, `claude-opus-5-5`, `claude-opus-5`, `claude-opus-4-8`
- Fable: `claude-fable-5-2`, `claude-fable-5-1`, `claude-fable-5`
- Mythos: `claude-mythos-5-2`, `claude-mythos-5-1`, `claude-mythos-5`
- Sonnet: `claude-sonnet-5-6`, `claude-sonnet-5-5`, `claude-sonnet-5`
- Haiku: `claude-haiku-5-5`

The subset you can use differs by platform.